**Can I build a podcast-style or classroom-style Zoom layout with just drawParticipant and drawImage?**

Yes. The Immersive Experiences guide in the Zoom plugin, a partner-built Claude plugin in Anthropic's knowledge-work-plugins repository, lists drawParticipant and drawImage as the key APIs for four patterns built on the Zoom Layers API, which lets an app replace the gallery view with a custom layout. The podcast layout shows 2-3 hosts with a custom background. The talk show shows a large host plus a row of guests. The classroom makes the teacher prominent and shows students as thumbnails. The branded meeting combines a company background with participant positions.